**I inherited our Claude Tag admin setup. How do I see which Google Cloud identities are connected, tell which ones use a service account, and delete a stale one?**

Look at the **Cloud roles** table on the **Federated agent access** page, under **Claude Tag** in the admin settings sidebar. Its columns are **Role**, **Access bundle**, **Allowed hosts**, **Added**, and **Actions**.

Each Google Cloud connection's name appears under **Role**, with the provider and a **Google Cloud** chip beneath it. When the connection acts as a service account, the service account is named there too. The name is another clue, since a connection is named after its service account, or after the provider's ID when there is none. To delete a connection, use **Remove** under **Actions**.